**An authorization server on a separate origin**

A separate-origin authorization server, such as an identity provider's, is allowed for a connector (remote MCP server) in the Claude for M365 add-ins on Bedrock, Vertex AI, Foundry, or an LLM gateway, provided the MCP server names it in protected-resource metadata. All OAuth sign-in requirements still apply to it, including open registration (dynamic client registration for a public client). It must also serve its own metadata, as in RFC 8414 or OpenID Connect Discovery, with an `issuer` that matches the entry in `authorization_servers`.